**Q: What does `can't be written (EROFS)` mean after `/model` in Claude Code? My `~/.claude/settings.json` is a link to a file another tool generates.**

Claude Code tried to save your model pick as the default, and the write to `~/.claude/settings.json` failed. The code in parentheses is the operating system's error code. `EROFS` appears when the settings file, or the file it links to, sits on a filesystem that refuses writes. The current session does use the model you chose, but the saved default is unchanged. Ordinarily you'd make the file writable and switch models again. Because another tool generates your file, set the `model` key in that tool instead.